Under 10,000 characters is the size to aim below when writing the system prompt of a Claude Code plugin agent, an autonomous subprocess that handles multi-step tasks. Within that space the prompt has several jobs: name the agent's specific responsibilities, walk through the process step by step, say what the output looks like, set quality standards, and cover edge cases and error cases. These criteria come from the best practices in the agent-development skill, part of the plugin-dev toolkit in anthropics/claude-plugins-official.